**Handling a refusal yourself on the Claude API**

Some developers want refusal handling to live in code that they write. On the Claude API this takes the form of a check followed by a resend. The application's code notices that a request was refused, and the same code submits the request to a second model. Both the detection and the resend are the developer's doing in this approach. Claude Platform's example for it is titled "Retrying a refused request on another model."